Two advisors is the shortest supported list in the Claude API's beta advisor tool, where an executor model asks an advisor model for strategic guidance mid-generation. The two entries are `claude-mythos-5-2` and `claude-fable-5-2`, and the list belongs to the Claude Fable 5.2 and Claude Mythos 5.2 executors. A developer running demanding reasoning or long-horizon agentic work on either model can therefore name only Mythos 5.2 or Fable 5.2 in the advisor tool definition's `model` field.